While reviewing a colleague's pull request, a site reliability engineer at an online retailer wonders whether the Terraform lookup of a Bundle's Slack attachment needs a beta flag added by hand. It does not need the base one. The `anthropic_beta_claude_tag_bundle_target` data source in the Anthropic Terraform provider (`anthropics/anthropic`) always sends `experimental-claude-tag-2026-10-21` in the `anthropic-beta` header.

Its only optional argument is `betas`, a List of String. Values listed there are sent in the `anthropic-beta` header in addition to `experimental-claude-tag-2026-10-21` and in addition to the provider's own `betas`. The argument adds to those values.

```hcl
data "anthropic_beta_claude_tag_bundle_target" "oncall" {
  bundle_id = "capp_..."
  target_id = "btgt_..."
  betas     = ["..."] # extra anthropic-beta values, optional
}
```

He approves the version that leaves `betas` out, since his colleague needed no extra values.